**Where exactly does Anthropic's security responsibility end when I self-host?**

*I'm drawing a threat-model boundary for Claude Managed Agents. Specifically: if one tool run interferes with another in the same sandbox, whose problem is that?*

Draw the line at the sandbox itself, and put that scenario on your side of it. With self-hosted sandboxes in Claude Managed Agents (beta), Anthropic secures the parts it runs: session and work queue integrity, multitenant isolation, and agent-context minimization. Its security boundary stops at the sandbox. How individual tool executions are isolated from each other inside that boundary is entirely your responsibility.

Keep in mind that tools run with whatever permissions your process has. Apply least privilege to the process user, and mount only the directories that your tools require.